**Leftover `ANTHROPIC_AUTH_TOKEN` in a CI job: harmless?** It's from an older setup. We use a profile with the Anthropic Terraform provider now, so I figured it just sits there.

Remove it. When `ANTHROPIC_AUTH_TOKEN` or `ANTHROPIC_API_KEY` is set, the provider uses that variable in preference to a profile, and it prints no warning. Your runs against the Claude API could use the old credential without any notice. Delete the variable from the job, or from your shell when you work locally.

There is one exception. If the provider block sets the `profile` argument, the configuration always uses that profile and ignores every other credential in the environment:

```hcl
provider "anthropic" {
  organization_id = var.organization_id
  profile         = "admin"
}
```